If returned thinking blocks from every prior turn remain in context with no extra configuration, the Claude API request is going to one of these models:

- Claude Opus 5.6, 5.5, 5, 4.8, 4.7, 4.6 or 4.5
- Claude Sonnet 5.6, 5.5, 5 or 4.6
- Claude Haiku 5.5
- Claude Fable 5.2, 5.1 or 5
- Claude Mythos 5.2, 5.1 or 5, or Claude Mythos Preview

Keeping thinking from all earlier turns is their default, and thinking block clearing can change it.